**Setting a cutoff for a Claude Academy report**

To stop a list of Claude Academy enrollments at a cutoff, so that it reads only up to a chosen update time, add an upper time filter to the Admin API request `GET /v1/organizations/academy/enrollments`. Write the cutoff with a time zone, for instance `2026-10-08T18:04:10Z`. Leaving the sort at the default `created_at` doesn't meet the filter's requirements, so the request needs `order_by=updated_at` too. The cutoff goes in `updated_at[lte]` or `updated_at[lt]`.